`workflow_run.created`, `workflow_run.status_ended` and the other `workflow_run.*` events let a client track a dynamic workflow run in Claude Managed Agents (beta). They show up on the primary thread's stream, and listing the session's events returns them as well. No webhooks exist for them. The workflow that the agent wrote isn't shown, and neither are the agent's calls that start and manage runs, which leaves these events as the way to follow one.